Snow reports for a ski resort's website go out only if a developer's laptop is awake to fire a timer script that starts the agent. The marketing lead has a second wish: a way to redirect the agent midway when a lift closes. Claude Managed Agents (beta) has a separate feature for each need. Scheduled deployments run an agent on a recurring cron schedule, so they replace the laptop timer for the regular report. The session event stream is for handling events and steering the agent while it runs, which suits the lift-closure case. Events are the messages exchanged between the application and the agent, including user turns, tool results and status updates. In the Python SDK, `client.beta.sessions.events.stream(session.id)` opens the stream and `client.beta.sessions.events.send` sends events to the session.